**Can I paste the Bedrock ZDR portal link into our big team channel so the admin finds it tomorrow morning?**

That plan has two problems. The link contains the application token that the AWS CLI returned when you requested zero data retention (ZDR) on Amazon Bedrock, so send it to the admin as a secret. It also works for only an hour, so it won't last overnight.

Build the link like this:

```text
https://portal.anthropic.com/partner-login/aws#applicationToken=<application token>
```

Along with it, give the admin the AWS account ID, the organization to sign in to, and the instructions for linking the account and accepting the terms.